**Troubleshooting: `400` errors on reports by project or project tag**

**Applies to:** the Usage and Cost Analytics API on Claude Platform, for usage or cost reports that use projects or project tags (beta header `analytics-usage-cost-2026-08-24`). A dimension is a field that you group rows by in `group_by[]`.

**Too many filter values.** One request can filter by 20 project tag values at most, counted over all keys. When trimming the list, remember that values on the same key combine with OR and different keys combine with AND.

The remaining checks concern requests that group by project, project tag, or both.

**Another dimension shortened the range.** Look through `group_by[]` for anything besides `claude_project_id`, project tags, `cost_type`, and `token_type`. Every other entry, `model` for example, counts as another dimension. With one or more of them present, the range can be no longer than 3 days and the request can group by up to 5 project tags.

**The time bucket is too fine.** Alongside another dimension, `time_bucket_width` must be `1d` or left unset. The widths `1h` and `1m` aren't supported in that combination.

**`ending_at` is absent.** This parameter marks the end of the range. It is required once the request sets `time_bucket_width` or includes another dimension. Its name is `endingAt` in Java and PHP and `EndingAt` in C# and Go.

**The request uses `rbac_group_id`.** Grouping by project or project tag can't be combined with grouping by `rbac_group_id` or with an `rbac_group_ids[]` filter, so remove them.

**`group_by[]` has too many dimensions.** The API permits five. Include `claude_project_id` in your count and leave project tags out of it.